Supporting material starts on page 35 of an initiation report built with Anthropic's initiating-coverage skill. A pointer to the Excel financial model goes in Appendix A. Extended management biographies go in Appendix B when the main text lacks them, extra product detail goes in Appendix C when it is needed, and the list of industry data sources goes in Appendix D. The disclosures share these closing pages. The skill's report template, part of the equity-research plugin in anthropics/financial-services, heads them "PAGES 35+: APPENDICES & DISCLOSURES".